`compact_20260112`, the Claude API's context edit for compaction, triggers automatically once a conversation's context reaches a token threshold. At that point the earlier conversation is replaced with a summary. The threshold has a minimum of 50K tokens, and it is set through the edit's `trigger` field, shown here as a Python dict with a value of 180,000:

```python
{
    "type": "compact_20260112",
    "trigger": {"type": "input_tokens", "value": 180_000},
}
```

The edit is used with the beta `compact-2026-01-12`.